The `args` field in a Claude Code command hook entry affects how the hook's script is launched. A command hook is a settings entry with `"type": "command"` that names a script to run. When `args` is an empty list, Claude Code runs that script directly instead of through a shell. This entry for a release-gate script shows the form:

```json
{ "type": "command",
  "command": "${CLAUDE_PROJECT_DIR}/.claude/hooks/release-gate.sh",
  "args": [] }
```